Incoming mail can be categorized by Claude instead of by keyword filters in the email-agent demo of Anthropic's claude-agent-sdk-demos repository. A TypeScript listener (a script triggered by an event, here `email_received`) builds a prompt from three parts of the email, and the body is truncated to its first 500 characters:

```typescript
const prompt = `Classify this email and suggest actions:

From: ${email.from}
Subject: ${email.subject}
Body: ${email.body.substring(0, 500)}`;
```

Text beyond character 500 is not sent to Claude. The example that builds its prompt from these fields is "AI Email Classifier", id `smart_classifier`, in `smart-classifier.ts`.